Claude can come back in a Slack channel after that channel is removed from Claude Tag, because a removed channel inherits whether Claude is on. Removal is therefore not a dependable way to switch Claude off. A team that manages the channel with Anthropic's Terraform provider, and simply wants Claude off there, should leave the `anthropic_beta_claude_tag_slack_channel` resource in the configuration and set `enabled = false` in its `settings`. The provider applies this through the Claude Tag API, a beta limited to Claude Enterprise organizations.